**Surely we're not supposed to push an OAuth client secret to every laptop? I was taught a client secret must stay on a server, yet the Google sign-in setup for Claude Desktop on 3P puts it in the device profile.**

Shipping it is safe in this case. The in-app Google sign-in to Google Cloud's Agent Platform (formerly Vertex AI) uses an OAuth client of type **Desktop app**, and for installed applications Google does not treat the client secret as confidential. What protects the flow is PKCE together with the loopback redirect to `http://127.0.0.1:<port>`. Distribute the client ID and the secret in your managed configuration profile. This reasoning applies to the Desktop-app client you create for this sign-in flow.